**Q: Do ZDR or customer-managed keys block Claude Code cloud sessions?**

Both do. An organization with Zero Data Retention (ZDR) enabled can't use Claude Code cloud session features, and that includes `/web-setup`, the terminal command that sends a local `gh` CLI token to a Claude account to connect GitHub. An organization that uses customer-managed encryption keys (CMEK) can't start cloud sessions either. These restrictions depend on the organization's configuration, so having a plan or seat that normally includes cloud sessions isn't enough when either one applies. Cloud sessions here means Claude Code sessions that run on cloud infrastructure rather than on your own machine.